# Anatomy of a plugin in claude-tag-plugins

In the anthropics/claude-tag-plugins repository on GitHub, each SaaS service that @claude can connect to is packaged as a separate plugin. CONTRIBUTING.md places every plugin under a `<service>/` directory and says its layout must be followed exactly. There are four parts:

- `.claude-plugin/plugin.json`, the manifest, records the name, description and version.
- `skills/<service>-api/SKILL.md` holds the connection guide and core operations.
- `skills/<service>-api/references/` holds full endpoint catalogs, which are read on demand.
- `skills/<service>-api/scripts/` holds executable helpers, where a plugin has them.

The two kinds of documentation divide the work between them. `SKILL.md` explains how Claude should authenticate to the service and call its API. Any credential in it is referenced as an environment variable and is never hardcoded. Its prose stays qualitative, leaving detail to the API reference docs, and it may not state specific performance numbers or benchmark claims unless a citation accompanies them.

The `references/` directory carries that detail, under a rule about authorship. Its files must be original summaries of the vendor's API, and verbatim copies of vendor documentation are excluded. The guidelines give the reason: documentation from vendors such as Atlassian, Salesforce and Snowflake carries restrictive terms, and "even substantial paraphrase can be an issue." A contributor therefore summarises the shape of the API in their own words.